Attendees at Code with Claude who want to see how Anthropic's engineers actually work with Claude Code from one day to the next have a workshop devoted to that question. The program gives it 45 minutes, starting at 10:00 and ending at 10:45, and names Anthropic's Jason Schwartz as the person leading it. The session is called "How we Claude Code".